**Claude Code says "nothing was drawn" above the prompt, but I can clearly see some of my mods' rows. Is that a bug on my end?**

What you see is the normal behavior. The line in question is:

```text
hooks: ui.render (AbovePrompt) refused: a row past the limits of the band; nothing was drawn
```

It appears when the rows that mods draw in the band above the prompt don't fit the band's limits when taken together. The ending overstates the result: rows that fit are still drawn. To get the missing rows back, the mods drawing there need their `ui.render` hooks to return smaller trees. The leading `hooks` means several loaded mods draw at that site, so check each one.